**`web_fetch` and `web_search` set to `enabled: false`**

`web_fetch` and `web_search` are the two web tools configured under the `agent_toolset_20260401` tool entry of a Managed Agents agent. In a file synced by `ant apply` (Anthropic's `ant` CLI, 2.18.0 or later), disabling both in the frontmatter's `configs` list switches off the agent's web access. The entry also carries a `default_config` whose permission policy has type `auto`.

```yaml
tools:
  - type: agent_toolset_20260401
    default_config: {permission_policy: {type: auto}}
    configs:
      - {name: web_fetch, enabled: false}
      - {name: web_search, enabled: false}
```